**I'm writing the error handler for our Claude Tag API client. How do the error codes line up with HTTP statuses, and what if I see a code I don't recognize?**

In the Claude Tag API (beta, Claude Enterprise organizations only), a response can carry a code in `error.details.error_code`. Access errors, such as `api_key_scope_missing`, all use status `403`. Settings and channel errors, such as `environment_archived`, use `400`, with one exception: `environment_not_found` uses `404`.

Give your handler a fallback branch. When a code isn't among the documented ones, act on the response's HTTP status. As you read message text, note that the word "place" refers to either a channel or a workspace.